The weekly digest is a compact variant included in the `oncall-handoff` template of Anthropic's claude-tag-oncall plugin. It is written for a broad audience, fits in one screen, and is grouped by service, not by category. Its header gives counts of pages, high-urgency pages, incidents and open items. One line per service follows, which can be as brief as "**search-svc** — quiet." The closing line reports how many items were carried forward and how many were resolved that week, and links to the full report.